**Half our team calls the Messages API directly and half builds on Claude Managed Agents. Is moving to Claude Haiku 5.5 the same job for both groups?**

No, the two groups follow different paths. The Claude Haiku 5.5 migration checklist is written for Messages API code. Its baseline is code that calls Claude Haiku 4.5 today, and for that code the items that apply to every starting model are the complete list. Messages API code still on Claude Haiku 3.5 or Claude Haiku 3 does those same items plus a set of extra changes for older Haiku models.

The people on Claude Managed Agents use a separate procedure: the steps for moving an agent to a new model. Moving up to a Sonnet or Opus model is covered by other migration guides.